A paused Claude Security project is an exception to the usual handover that follows an owner's removal from the organization. Normally the project passes to someone with the Full role on it, or else to the Primary Owner or an Owner. When it is paused, it keeps its old owner until scanning resumes or someone with the "Manage all projects" permission transfers it. Claude Security, Anthropic's codebase vulnerability scanner, is in beta for Enterprise plans.